**Timeline of Safety Monitoring in a Protocol from the Clinical-Trial-Protocol Skill**

The clinical-trial-protocol skill of Anthropic's healthcare plugin (anthropics/healthcare) lays out when adverse events (AEs) are collected and when participants are examined. An AE, in the ICH-GCP definition the skill uses, is any untoward medical occurrence in a participant given a pharmaceutical product or medical device, related to treatment or not.

**Consent to first dose.** Protocol Section 8.3.4 must specify whether AE collection begins at informed consent or at the first dose. Events that fall after consent but before the first dose are captured as baseline conditions in the medical history.

**Baseline.** A complete physical examination covers all body systems. A pre-existing condition that later worsens is counted as an AE.

**Interim visits.** The physical examination is directed, concentrating on intervention-related findings. AEs are assessed at each study visit per the Schedule of Activities. The investigator elicits them with a question such as "Have you had any health problems since your last visit?", and symptoms the participant volunteers are included too.

**Between visits.** Participants are instructed to report new symptoms immediately.

**Final visit.** The complete examination of all body systems is repeated.

**After the last dose.** For drugs, AE collection ends 30 days after the last dose. For devices it may run longer, for 90 days, 6 months or through the final visit, and long-acting agents or biologics may also have an extended period. Serious adverse events (SAEs) related to the intervention continue to be collected beyond the 30 days.

**Follow-up.** Each AE is followed until it resolves, stabilizes or is determined unlikely to resolve. One still ongoing at study completion is followed until resolution or for a minimum of 30 days after the last dose. SAEs are followed until resolution or stabilization.